An IT administrator supports developers on Intel Macs, Arm Linux servers and Windows laptops, and he wants to know whether each group has a prebuilt package of the Claude Agent SDK for Python (`claude-agent-sdk`). The release workflow builds platform-specific wheels on five GitHub Actions runners, and each runner yields one platform tag:

| Runner | Platform tag |
|---|---|
| `ubuntu-latest` | `manylinux_2_17_x86_64` |
| `ubuntu-24.04-arm` | `manylinux_2_17_aarch64` |
| `macos-latest` | `macosx_11_0_arm64` |
| `macos-15-intel` | `macosx_11_0_x86_64` |
| `windows-latest` | `win_amd64` |

His Intel Macs match `macosx_11_0_x86_64`, built on `macos-15-intel`. The Arm Linux servers match `manylinux_2_17_aarch64` from `ubuntu-24.04-arm`, and the Windows tag is `win_amd64`. The remaining two targets cover x86_64 Linux and arm64 macOS.